**Getting Started Pattern (Single Module), Zoom plugin**

"Getting Started Pattern (Single Module)" is an example file in the rivet-sdk skill of the Zoom plugin, which sits in the partner-built folder of Anthropic's knowledge-work-plugins GitHub repository. Its path is `partner-built/zoom-plugin/skills/rivet-sdk/examples/getting-started-pattern.md`. The example shows a minimal bootstrap of Zoom's Rivet SDK for Team Chat, with support for OAuth installation. It creates a `TeamChatClient`, registers one webhook event handler and starts the server. The Zoom plugin itself is a Claude plugin for planning, building and debugging Zoom integrations.